Before posting excerpts from a guest lecture, a university communications officer wants to review what each excerpt contains, read the speaker's words, adjust the edit, and mask a curse that slipped out. She asks which actions are available for that review stage. The OpusClip plugin for Claude includes these tools for reading and editing clips:

```
opusclip_list_clips
opusclip_describe_clip
opusclip_get_transcript
opusclip_get_editing_script
opusclip_apply_editing_script
opusclip_create_censor_job
```

Going by their names, the first three concern reading: listing clips, describing one clip, and getting a transcript. The pair `opusclip_get_editing_script` and `opusclip_apply_editing_script` concerns an editing script, with one to get it and one to apply it. The last, `opusclip_create_censor_job`, matches the plugin's stated ability to censor sensitive moments, which is her concern with the curse.